**Windows-MCP (Claude marketplace plugin)**

Windows-MCP is a plugin listed in the Claude marketplace at claude.com/marketplace/plugins/windows-mcp. Its listing summarizes it in one line: "MCP Server that enables Claude to interact with Windows OS". In that role, the server sits between a large language model and the Windows operating system. The project is open source, and its marketplace page includes an "Add to Claude" link.